`ANTHROPIC_ENVIRONMENT_KEY` is the environment key used in Claude Managed Agents self-hosted sandboxes, the mode (`config.type: "self_hosted"`) in which tools execute on infrastructure you control. Its value has the format `sk-ant-oat01-...`. The key's scope is the work queue of a single environment, meaning the queue that your worker long-polls for work items. You create it in the Console, on the environment's page, with the "Generate environment key" action. Console-generated keys of this kind do not work on Claude Platform on AWS or on Claude Models on Google Cloud (Anthropic managed).